**How to set up and test `commerce-common`**

`commerce-common` is the package of shared mechanisms in Anthropic's anthropics/commerce-agents repository. These steps prepare a checkout and run the package's tests.

1. Clone the repository and install its packages. The quick start calls for Python 3.11+.

```bash
git clone https://github.com/anthropics/commerce-agents.git && cd commerce-agents
python3 -m venv .venv && source .venv/bin/activate
pip install -r requirements.txt       # the seven packages and their pinned dependencies
```

2. Know which optional dependencies your work touches. Two modules need packages of their own. `agent_sdk.py`, the shared plumbing for the SDK runtimes and home of their `round_closes_turn` hook, needs `claude-agent-sdk`; the `[sdk]` extra installs it. `mcp_server.py`, the shared plumbing for the MCP servers, needs `mcp`, which comes with the `[mcp]` extra. That second module holds the loopback bind guard and `registrar`, which leaves out switched-off tools and the `status` argument. A third extra, `[examples]`, adds what the example hosts import.

3. Take the test tool versions from `requirements-dev.txt`, the file that pins them.

4. Run the suite:

```bash
pytest commerce-common/tests
```

5. For tests that should run without credentials, use `testing.py`. It supplies scripted stand-ins for the client's streaming and `create` calls, along with a spy memory store.